Mei uses Claude Code through an API key and likes to leave a long conversation open while she answers emails for fifteen minutes at a time. Each first message after a break seems pricey. Her friend on a subscription takes similar breaks and doesn't see the same jump.

The difference is the prompt cache. Claude re-reads old context on every turn, and that re-reading is discounted while the cache is warm and full price once it expires. On a subscription the cache lasts about an hour. On an API key, a cloud provider, or usage credits, it lasts five minutes, so Mei's breaks outlast it while her friend's don't.

Subagents, the helpers Claude delegates work to, get five minutes unless that is changed. If Mei no longer needs the history after a break, `/clear` stops her from paying to re-read it.